A researcher edits a dozen analysis scripts during long Claude Code sessions and commits only at the end of the day. After the conversation is condensed, Claude no longer seems to know which files have pending edits, and he ends up listing them himself.

The condensing is compaction, which drops a lot of detail. A hook, code that Claude Code runs at a fixed point, can restore that list each time. He registers this in a settings file such as `.claude/settings.json`:

```json
{
  "hooks": {
    "SessionStart": [
      {
        "matcher": "compact",
        "hooks": [{ "type": "command", "command": "git status --short" }]
      }
    ]
  }
}
```

The `compact` matcher makes the SessionStart hook run right after compaction. It executes `git status --short`, and the printed list of uncommitted changes goes back into context. Running `/hooks` in Claude Code checks that the hook is registered.